**Q: When I read a resource over MCP, do I just get a blob of text? How would my client know whether it's JSON or a plain document?**

You get more than the text. A resource read response in the Model Context Protocol (MCP) includes three things. The first is the actual content, which is text or data. The second is a MIME type, a label such as `application/json` that tells the client how to parse the content. The third is other metadata about the resource.

The MIME type answers your second question. A Python MCP client can check the resource's `mimeType` value: when it is `application/json`, the client parses the text as JSON, and otherwise it can return the raw text content.